**Gaining confidence that a prompt is reliable**

Much greater confidence in a Claude API prompt comes from scoring it and letting objective metrics guide each revision, instead of relying on a few informal trials. The tradeoff is real: this method takes additional effort and costs more than testing once or tweaking for a corner case or two. A developer who accepts that tradeoff runs the prompt through an evaluation pipeline and iterates on the scores that it produces.